During weekly design reviews on Zoom, an architect wants three buttons in her firm's in-meeting app: one that shows the app to everyone, one that asks colleagues to open it themselves, and one that sends a person to the full project site outside Zoom.

Each button maps to one Zoom Apps SDK method, as listed by the zoom-apps-sdk skill in the partner-built Zoom plugin for Claude. `shareApp()` shares the app screen with participants. `sendAppInvitation()` invites users to open the app. `openUrl({ url })` opens a URL in an external browser.

All three have to be declared as capabilities in `config()`, since calling an unlisted API throws an error:

```javascript
await zoomSdk.config({
  capabilities: ['shareApp', 'sendAppInvitation', 'openUrl'],
  version: '0.16'
});
```

Each also requires the `zoomapp:inmeeting` OAuth scope, added on the app's Scopes tab in Zoom Marketplace. Without the scope, the capability fails silently or throws an error.